`claude agents` is the Claude Code command that opens agent view, a feature in research preview. Agent view is a single screen for sessions running in the background. It shows every session, the state each one is in, and which of them need your input.

```
claude agents
```